A procurement manager at an insurance broker is drafting next quarter's budget. His company has an existing spending commitment with Anthropic and holds some credits, and he wants to know which of these can cover the Claude usage inside ClickHouse Cloud, the fully managed analytical database his analysts use.

The relevant feature is linked billing (beta), which lets a customer whose Claude Platform organization is billed directly by Anthropic link that organization in ClickHouse Cloud. Anthropic then bills the Claude usage there, and the customer can use an existing Anthropic commitment or pay as you go. Two limits affect his budget. Some credits can't be used, so he cannot assume the company's credits will apply. Any subscription that ClickHouse Cloud charges is billed separately, so it needs its own line apart from the Claude usage that Anthropic bills.